**`owner/*` entries and Claude Tag repository limits**

An `owner/*` entry in a Bundle's repository list, such as `acme/*`, counts once toward the limit of 1,000 distinct entries. The remaining limits are 32 GitHub organizations and personal accounts, 5,000 individually named write-access repositories and 5,000 read-only repositories per organization or account. Those three also count access that the lists leave out, such as access to a personal account's repositories. The limits apply to updates that add an entry in the Claude Tag API, a beta for Claude Enterprise organizations only.